**Our UI shows the refusal's `explanation` text to the user, and sometimes the box is blank. How should we handle that?**

Don't depend on that field being filled. Some Claude API refusals map to no named category, and those carry `null` in both `category` and `explanation`. Sending the request again won't populate them, because the values stay `null` on a retry. Detect the refusal from `stop_reason` and display wording that you wrote yourself, as in this Python example, where `response` is the returned message:

```python
if response.stop_reason == "refusal":
    print("We couldn't answer this request. Try rewording it.")
```

This branch works whether or not the refusal has a category.